**I noticed a plugin called Pyvar Arch Data Ingestion in the Claude plugin marketplace. I'm guessing it's about getting data in with Polars and Parquet. Is that right, and is it verified?**

That guess matches the listing. Pyvar Arch Data Ingestion appears in the Claude plugin marketplace on claude.com, and it carries the "Anthropic verified" label. Its description reads: "Arch: Polars lazy scan, PyArrow, Parquet, Arrow IPC, schema validation". Polars and Parquet are therefore two of the five topics it names, and the other three are PyArrow, Arrow IPC and schema validation. The Polars item is specifically the lazy scan. The listing also includes a "View source" link for the plugin.